**Schema exercise: a job-posting parser that keeps failing**

*Problem.* A parser sends job postings to Claude Opus 5.6 with structured outputs, the Claude API feature that holds the reply to a JSON schema. The prompt says that a posting may omit the salary, but the schema demands a string for `salary`. Some postings end in `stop_reason: "schema_enforcement_failed"`, both on the first try and after one resend. What should change?

*Solution.* A repeated failure is the cue to compare prompt and schema, which must ask for the same keys and values. Here the prompt permits a missing salary while the schema has no place for one. Allowing `null` gives that reply somewhere to go:

```json
{
  "type": "object",
  "properties": {
    "title": {"type": "string"},
    "salary": {"type": ["string", "null"]}
  },
  "required": ["title", "salary"],
  "additionalProperties": false
}
```

*Follow-up.* Suppose an input is a blank page with no job title at all. More attempts rarely help when the input lacks a required value or falls outside what the schema can express. Log that request, or route it to a person.

*Checking the result.* The new schema does not remove the need to inspect `stop_reason` ahead of any parsing. Three values signal output that may be unusable. With `"refusal"`, Claude declined for safety reasons and the output may not match the schema. With `"max_tokens"`, the output may be incomplete and the limit should go up. The third, `"schema_enforcement_failed"`, is returned by Claude Opus 5.6 and Claude Sonnet 5.6 when the output never matched the schema.